**Q: For filings tied to an anniversary month, I take it the entity-compliance skill needs our formation date. Is that so, and what if we never recorded one?**

That's correct. The entity-compliance skill in Anthropic's claude-for-legal corporate-legal plugin calculates anniversary-based deadlines from the `formation_date` stored on the entity's record in `compliance-tracker.yaml`. The field can hold a date or be null:

```yaml
    formation_date: "[date or null]"
```

When `formation_date` is null, the skill has Claude set the status to `unknown` and flag the item for confirmation rather than produce a deadline. In the tracker, `unknown` means there is no information and manual confirmation is needed. An entity whose filing has a `due_basis` of anniversary month therefore needs its formation date on record before a due date can be calculated.